**Reading what a Managed Agents session has consumed so far**

How much has a Claude Managed Agents session cost at public list rates? The answer comes as `{amount, currency}` in `list_cost`, where the amount is a string holding an integer number of cents (minor units), not dollars. Beside it are running totals for tokens, web search and fetch request counts under `server_tool_use`, and `active_seconds`. All these figures are cumulative and live in the session's `usage` object.